**Decision guide: which verifier for the Access Transparency transparency log?**

Organizations with Access Transparency enabled (available to eligible customers) get a transparency log, a tamper-evident record of their Access Transparency events, read through the Compliance API. The log is in beta. Verifying it is optional, and there are three ways to do it.

**Choose `axt-verify` for a ready-made tool.** It is Anthropic's open-source verifier for this log, published at https://github.com/anthropics/axt-verify. Keep it on a release that rebuilds the newest leaf version your log writes. The leaf version is the first byte of a leaf entry and says which fields the leaf commits to.

**Choose a generic tlog-tiles client if you already run one.** Tiles, entry bundles, and checkpoints use two open wire formats: C2SP tlog-tiles (https://c2sp.org/tlog-tiles) and C2SP signed note (https://c2sp.org/signed-note). A client that supports ECDSA note keys can compute proofs from the hash tiles. It needs a thin wrapper that sends the `x-api-key` and `anthropic-version` headers and, for a parent-organization key, the `organization_id` parameter.

**Write your own if you want to control every step.** These specifications cover the work:

| Job | Specification |
|---|---|
| Parse tiles, entry bundles, and checkpoints | C2SP tlog-tiles and C2SP signed note |
| Merkle tree, inclusion proof, and consistency proof algorithms | RFC 9162 |
| Canonical JSON for leaves | RFC 8785, the JSON Canonicalization Scheme |

A verifier that pins the published key fingerprints needs the new fingerprint and its switch date before a planned signing key rotation. Anthropic announces those at least 30 days ahead.

Whichever route you take, the log is provided for information. It is not designed or certified to satisfy any security, privacy, or regulatory requirement.